**What's the address for listing review cases if our Claude setup is the Anthropic managed one on Google Cloud?**

On Google Cloud (Anthropic managed), List Review Cases, an endpoint of the beta compliance API, takes a GET request at this URL:

```
https://claude.googleapis.com/v1/projects/$ANTHROPIC_GOOGLE_CLOUD_PROJECT/locations/global/claudeOrganization/invoke/v1/compliance/review/cases
```

The host is `claude.googleapis.com`. Your project goes into the path in place of `$ANTHROPIC_GOOGLE_CLOUD_PROJECT`, and the location segment reads `global`. After `claudeOrganization/invoke` comes `/v1/compliance/review/cases`, the same path that the direct Claude API serves at `api.anthropic.com`. Note that `v1` appears twice, once right after the host and once after `invoke`, and both belong in the URL.